A contract-review tool built on the Claude API signs a law firm with 300 employees. The developer's first sketch loops over the firm's seat list and registers every lawyer and paralegal with Anthropic separately.

That design doesn't match how user profiles work on Claude Platform. A user profile lets Anthropic tell one end customer's traffic apart from the rest, and each end customer gets exactly one. When the end customer is a company, the company is the unit: the law firm receives a single user profile, not 300.

The developer calls `POST /v1/user_profiles` once for the firm and stores the returned `uprof_` ID on the firm's customer record. Whether a partner or an intern uploads a contract, the tool sends that same ID on the request. A second law firm that signs up later gets its own profile.